# Change request review: "Resume the agent as soon as the alert clears"

**Proposal.** On our self-hosted Claude Managed Agents server, risk detection paused the release-notes agent. The requester wants to resume it right away and expects its workflow run to pick up where it stopped.

**Decision: returned with four comments.**

1. **Permissions.** The requester isn't an administrator, and only an administrator can lift an automatic pause. **Resume** is the console's name for unpausing. Plan for the next risk check pausing the agent again.

2. **Timing.** The agent's `status.type` was still `pausing` when the request was filed. Unpausing before `paused` allows a worker to run an open tool call with no message from our client, or the agent to reply to an earlier message. Even at `paused`, custom tool calls and calls waiting for approval can stay open, so list those.

3. **Side effects.** The request treats commands marked as interrupted as never run. During `pausing`, any worker can start a queued command or file write, including one the history shows as interrupted. Commands already running usually end at once on the release's sandbox images, or within about 30 seconds if the worker responds, but other workers can finish them. Stop the sandbox and check whether the last tool calls took effect.

4. **Workflow run.** It won't continue because of the unpause. A run that paused with the agent stays paused until its session gets a message asking the agent to resume it, and paused time counts toward its time limit. If the run ends after the unpause, the agent can begin a turn unprompted. To rule that out, end the session's runs and wait until they leave the list of open runs.